# Design note: which GitHub identity the local connector uses in Claude Desktop on third-party inference

The local GitHub connector, Claude Desktop's built-in github-mcp-server, can get its token in three ways. The `clientId` field of the `managedMcpServers` entry determines which.

**No `clientId`.** In Claude Desktop 20.10192.0 or later, users connect with their GitHub CLI sign-in and the admin registers nothing. Earlier versions don't load this kind of entry. Three situations call for registering an app anyway:

- *Limiting the token's access.* Without an app, Claude has everything that the user's GitHub CLI sign-in has, bounded by the entry's `toolsets`, `readOnly` and `toolPolicy`.
- *Approving or auditing Claude separately.* Without an app, GitHub sees Claude's requests as coming from GitHub CLI.
- *A GitHub Enterprise Server address with a port.* GitHub CLI can't sign in there.

**An OAuth app's client ID.** The `scope` field, a space-separated list, sets the OAuth scopes requested at sign-in. When it is absent, the request is for `repo read:org read:user`. The field requires `clientId`, so it can't narrow a GitHub CLI sign-in.

```json
{
  "name": "GitHub",
  "server": "github",
  "clientId": "OAUTH_APP_CLIENT_ID",
  "scope": "repo read:org"
}
```

**A GitHub App's client ID.** A GitHub App can stand in for the OAuth app, using the same `clientId` field. Its permissions are defined in the app registration, and `scope` is ignored. Someone must also install the app wherever users need access.